**What's the actual difference between a hook and a skill in Claude Code? Both seem to make something happen automatically.**

They differ in what triggers them and in what runs. A hook is attached to a lifecycle event, a defined moment in a Claude Code session such as `PostToolUse` or `SessionStart`. When that event occurs, Claude Code runs the hook's shell command, HTTP request, MCP tool call, LLM prompt, or subagent. Claude doesn't decide whether it fires.

A skill is a markdown file of instructions that Claude reads and follows. It starts when you type `/<name>`, or when Claude matches the skill's description to your task. Because Claude interprets those instructions, the outcome can vary from one run to the next.